Because a Claude Managed Agents session holds on to the tools that it started with, changing the tools of an agent flagged by risk detection leaves older sessions unfixed. Closing that gap means interrupting whatever is still running and then going through the agent's sessions one at a time. For each, either update its tools or archive it, keeping in mind that an archive can't be undone and may cost the session its files. This work is known as updating existing sessions.